Should a curriculum builder always try to pick up where it left off after the API ends a long request for time? Its developer assumed so, and wrote code that grabs a token from every such response when a semester-long lesson plan is cut short.

The token isn't always present. On Claude Messages API requests that enable Resumable Messages (beta), `stop_reason` `server_timeout` means the API ended the request at or before its server timeout. The next step depends on the `type` of `stop_details.resumption`:

- **`available`:** resume the turn with the token found in that object.
- **Any other type:** the response has no resumption token, and the Resumable Messages troubleshooting guidance for that case applies.

The curriculum builder should test the type first and read the token only when it is `available`. In both cases the lesson plan received so far counts as truncated, since `content` holds only complete blocks.